**Our bootstrap server returns `sshHostProgramsPreinstalled: true`, yet Claude Desktop still uploads its helper to SSH hosts. Is this a bug?**

No, that is expected. In Claude Desktop on 3P (third-party deployments), this key is MDM only: the app ignores it in a bootstrap server's response, and the Admin Console doesn't offer it. Put it in an MDM profile or the local configuration file. There it makes the app run its SSH host programs from `/usr/libexec/claude-desktop-ssh` instead of uploading them.

Plan for three side effects before rolling it out. In Windows machine policy, the key hides all user policy. Switching it on or off interrupts work. And if no device policy can be read, the app may still upload its programs to the host.